Beth asks Claude to prepare her for a review with the Hendersons. Her firm has both Wealthbox and Redtail connected, the first lookup finds nothing, and she expects Claude simply to try the other one.

The `pre-meeting` skill in Anthropic's Claude for Financial Advisors plugin forbids that move. Under its Ask-Once, Then Route Convention, a name that doesn't resolve in the first system is not a reason to search the second. Claude asks which system is the book of record when the first search returns, whether it produced a match, several candidates, nothing at all, or an unreadable error. The skill's example is:

"I couldn't find the Hendersons in Wealthbox — is Redtail their book of record, or do they go by another name?"

The skill's reason is that which system holds the household is the advisor's to say, not Claude's to find out by searching.